**`stopped` or `404`: results of force-stopping a queue entry**

`stopped` is the state an administrator checks for after force-stopping a session's queue entry (its work item) on self-hosted Claude Managed Agents, while a `404` error is what a deleted session gets. The action follows stopping the sandbox and ends the token that the worker holds for the session. It needs two IDs, the session's and the environment's:

```python
client = Anthropic()

work = client.beta.environments.work.stop(
    "sesn_local_...",
    environment_id="env_local_...",
    force=True,
)
print(work.state)
```

The Python SDK method is `client.beta.environments.work.stop`, called with `force=True`.